**Incident Response Validation**

"Incident Response Validation" is the last of five scenarios in the `probe-sdk` skill of the partner-built Zoom plugin for Claude, hosted in Anthropic's knowledge-work-plugins GitHub repository. It applies during outage or performance alerts, when Zoom Probe SDK tests are run from the affected geographies. The tests serve to distinguish local device failures from Zoom/service-zone path issues. Incident response is then routed according to network and protocol-specific findings.